**`relaunchEnforcementHours` and `configRecheckIntervalMinutes`**

`relaunchEnforcementHours` and `configRecheckIntervalMinutes` are the two timing keys that a bootstrap server, an organization's endpoint for per-user Claude Desktop configuration, can return. The first changes the window in which a user can keep working before a required restart. The second changes how often running apps check for a new response. Their defaults in the flat format are:

```json
{
  "relaunchEnforcementHours": 24,
  "configRecheckIntervalMinutes": 10
}
```

If a device's profile sets only app-behavior keys, the app can take these keys from the profile alone and ignore the response's values.